# Recipe: live auction prices with Claude web fetch (Python SDK)

Web fetch is the Claude API tool that retrieves the content of a given URL. It caches results, so a fetch may return an older copy of a page. For an auction listing whose top bid moves by the minute, an older copy gives a wrong answer.

**Step 1: pick a version that knows the parameter.** The cache switch, `use_cache`, exists from `web_fetch_20260309` onward. The newer `web_fetch_20260318` accepts it too, along with `response_inclusion`, which no earlier version has. Microsoft Foundry deployments hosted on Azure support only `web_fetch_20250910`, so cache bypass is unavailable there.

**Step 2: turn the cache off.**

```python
client = anthropic.Anthropic()

response = client.messages.create(
    model="claude-opus-5-6",
    max_tokens=4096,
    messages=[
        {
            "role": "user",
            "content": "What is the top bid at https://example.com/auction/lot-42?",
        }
    ],
    tools=[{"type": "web_fetch_20260309", "name": "web_fetch", "use_cache": False}],
)
print(response)
```

**Step 3: find the fetch in the output.** Two blocks record it. The `server_tool_use` block has `name` `web_fetch`, the `url` inside `input`, and an `id` like `srvtoolu_01234567890abcdef`. The `web_fetch_tool_result` block repeats that value as `tool_use_id`. Its `web_fetch_result` object carries the `url`, a `retrieved_at` timestamp, and a `document` block with the page text in `source.data`. The timestamp is worth printing beside the bid.

**When to skip this recipe.** Bypassing the cache makes fetches slower. Use `false` only for rapidly changing sources like this listing, or when a user explicitly asks for fresh content. A request that reads the auction house's terms of sale should keep the default, `true`.